A tabletop role-playing app logs each session as an ordered list of player turns. Players ask Claude, "who promised to pay the innkeeper?" and the developer wants the answer linked to the matching turns in that list, without converting text positions back into turn numbers.

A custom content document in the Claude API's citations feature fits this. The developer supplies a `content` list of content blocks, one per turn, and sets `citations.enabled=true`. The API does no additional chunking, so the blocks stay exactly as provided.

Citations to the document identify a range of content block indices that corresponds to the original list. The range is 0-indexed with an exclusive end: the first turn is block 0, and a range from 2 to 4 covers the third and fourth turns. Those numbers work as positions in the app's own list of turns.